A bakery owner plans to forward a monthly sales summary from Claude to her accountant. One week's figures are missing, and she asks what a custom routine would do about the gap and how readable the result would be.

The skill authoring reference in Anthropic's Small Business plugin sets rules that every built skill inherits. A skill never invents a number: missing data is reported as missing, by name, because owners forward these outputs to banks and accountants. It writes in the owner's vocabulary and avoids accounting or marketing register. It offers one preferred path plus an escape hatch, not three options. It also names the specific record; the reference calls "Some discrepancies" unusable and "USD 412 on the Continental file, line 34" actionable. Under these rules, her summary should identify the missing week instead of filling in an estimate.